A structural biologist asked Claude to save his five-item personal benchmark as a skill and to show him the result. Scrolling through it, he finds four complete passages of text, but item 3 says only "a short methods paragraph about protein purification."

That line describes an input without containing it, and it needs fixing. The final step of the benchmark lesson in Claude Academy's beta course "AI Fluency for Scientists" is to check the skill: all five inputs, meaning the actual material that Claude works on, should appear written out in full. If any input is only described, he asks Claude to write it out and save the skill again. The check matters because each input has to be exactly the same on every run for the results to be comparable, and a description doesn't fix the wording.